**We're building an internal admin dashboard for Claude Platform. I want one panel on how our developers are picking up Claude Code, and another for viewing and adjusting throttling per workspace. Which APIs cover those?**

Each panel needs its own API. For the first, use the Claude Code Analytics API, which monitors developer productivity and Claude Code adoption.

The second calls for the Rate Limits API. It reads the rate limits configured for your organization and for its workspaces, and it can also set workspace rate limits. Note the difference in reach: reading covers both the organization and workspace levels, while the setting capability is for workspaces. On Claude Models on Google Cloud (Anthropic managed), the Rate Limits API endpoints you can call are the ones that read limits.